**If Claude Code auto-connects my sessions to Remote Control, can my teammates see or control them?**

*Our admin turned the default on, and I'm picturing coworkers browsing my terminal sessions.*

They can't. Auto-connect, the behavior controlled by **Enable Remote Control for all sessions** in `/config` or the `remoteControlAtStartup` setting, links an interactive Claude Code session to Remote Control as soon as it starts. It does so by signing in with your personal claude.ai account. A session started this way is listed only in the Claude apps for your account, such as claude.ai/code or the mobile app where you are signed in. Auto-connecting gives no other person access to the session.